Amara, a junior developer at a translation agency, sent a request to enroll one of the agency's clients through the Claude API. She got a success status back, logged it and closed the task. Her lead asks whether anyone passed anything on to the client.

What she called was Create Action URL, `POST /v1/user_profiles/{user_profile_id}/action_urls`, in the Claude API's beta user profiles API. Its return value is a `BetaUserProfileActionURL` object, which is a URL to give to the person who takes the requested action. With the action `{"type": "enroll_end_user"}`, that person is the end user whom the user profile represents. Amara's code therefore has one more step: read the `url` field from the response and hand it to the client, who opens it and is sent to the Verification Portal.